**Strange result: the newer Claude model scores below our old one on our eval, yet its answers read fine. The expected outputs were generated by the old model. Connected?**

Very likely. When an eval's expected outputs are a model's outputs, reference-match scoring (grading by closeness to the stored answer) rewards imitating that model, which is different from being right.

A migration is the worst case for this. Gold answers derived from the incumbent make the incumbent look best by construction, and the successor loses points for every stylistic difference. Your gap may therefore measure how differently the new model phrases things. An incumbent's outputs should never be the gold for an incumbent-versus-successor comparison, so this score can't settle your decision.